**If I never set up a voice profile, Claude will just work out my personality on its own when it drafts replies, right?**

No. The inbox-manager skill in Anthropic's Small Business plugin tells Claude not to guess a personality. When no shared voice profile exists, Claude is to write plainly in a neutral register and tell you the profile is missing, because a guessed voice produces exactly the generic copy an owner is trying to escape.

When a profile does exist, the skill's reply-drafting reference has Claude read it before drafting anything. Each reply is sent under the owner's name, and owners spot voice drift between the plugin's skills faster than anything else.